The `anthropic-user-profile-id` header carries a user profile ID on Claude Models on Google Cloud (Google managed), where the ID doesn't go in the request body. A user profile stands for one of your end customers. When the ID is malformed, the platform rejects the request with a `400`. Passing this check proves little, since a successful response doesn't confirm that the ID matches a user profile you created.